**Q: My agent on Claude Mythos 5.2 fails after I edit its history. Is there a way to push the request through anyway?**

Yes. The error likely comes from preserved thinking, which applies to every API account on Claude Mythos 5.2. It rejects Messages API requests whose system prompt, tools, or messages were modified ahead of a prior thinking block (an encrypted record of Claude's reasoning). You can opt in, through a header and setting, to have the affected thinking blocks dropped instead. The request then goes through, the model responds without seeing those blocks, and the API response tells you which ones were dropped. Dropping can significantly increase output tokens, so treat it as a stopgap while you update your integration.